Agent view is a feature of Claude Code that Anthropic introduced on May 11, 2026. It gives a user one place to manage all of their Claude Code sessions. The feature lives in the CLI, the command-line interface, and Anthropic describes it as improving how users visualize those sessions and interact with them.